Claude Mythos 5.2 handles two input types, text and images, and one output type, text. Its context window holds 1M tokens. Measured with the current tokenizer, which arrived with Claude Opus 4.7, that amount equals roughly 555k words or about 2.5M Unicode characters. Models older than Claude Opus 4.7 fit about 750k words in 1M tokens, so word estimates made for them overstate what fits. Access to Mythos 5.2 requires verification by Anthropic.